Two projects land on the same desk. In the first, an engineer will write the agent loop personally and wants fine-grained control, so direct model prompting access is the right match, and that is the Messages API. In the second, a job runs for a long time and finishes asynchronously. That one suits a pre-built, configurable agent harness running in managed infrastructure, which Anthropic offers as Claude Managed Agents.